**I've run internal systems for years, and we have several aging tools nobody has time to rewrite. Am I right that Base44 is positioned for rebuilding those, and not just for brand-new apps?**

You are right. Legacy system replacement is one of the uses given in the Claude Marketplace listing for Base44, an app-building platform powered by Claude. The listing says teams can rebuild outdated internal tools with a modern interface and current integrations, and that they can do so without a full development cycle. The scope it names is internal tools. Base44's general description also applies here: teams create and ship custom internal tools on their own, with frontend, backend, database and integrations included.